A freelance web developer has just installed a plugin so that he can hide an unfinished photo gallery on a client's site behind a switch, and he wonders which command comes first. The plugin is GrowthBook Skills from the Claude plugin marketplace, and its listing gives the order. He starts with `/growthbook:gb-setup`, which configures his GrowthBook API credentials. This comes first because the plugin's skills connect directly to the GrowthBook REST API. After that he can create a new feature flag, the switch he needs, with `/growthbook:flag-create`.

```
/growthbook:gb-setup
/growthbook:flag-create
```

The listing suggests other commands to try once setup is done, including `/growthbook:flag-search` to find and audit existing flags and `/growthbook:experiment-design` to plan an A/B test.